**Q: My gut says the transcripts from my `/claude-api build-eval` run are small enough to commit. Can I just go with that?**

Measure first. Before choosing, count the files and bytes under `.claude/hillclimb/<flow>/` twice: once with `traces/` (the run transcripts) and once without. Add the runner and the input files, wherever they live in your codebase.

You end up with two figures to compare. One reads like "N files, ~X MB" for the eval alone, and the other like "M files, ~Y MB" for the eval plus transcripts. The workflow quotes these counts beside the options when it asks what to commit, so the decision rests on actual sizes. Size is only part of it: transcripts are worth committing only when they are evidence that you want in the repo.